**`invalid_scope` and `invalid_grant`: ordinary OAuth errors are enough**

`invalid_scope` and `invalid_grant` are examples of the standard OAuth errors that an authorization server returns when a Claude Managed Agents workload authorization grant fails a check. The grant is a short-lived JWT from Anthropic that identifies an agent and its organization, and the feature is in beta. A token is issued only if every check passes, including issuer, signature, audience, time and replay. For a failure, no custom error format has to be designed.